**Q: We're a small company. Am I right that the $10,000 and $50,000 review limits in Anthropic's finance plugin are fixed rules we have to adopt?**

No, they are examples. The reconciliation skill in Anthropic's finance plugin says to set escalation thresholds from your organization's own materiality level and risk appetite, and it describes its figures as illustrative. In those examples, an individual reconciling item over $10,000 goes to supervisor review, and an individual item over $50,000 goes to controller review. A third trigger looks at the sum: total reconciling items over $100,000 also go to controller review. A small company can keep that structure, with limits for single items and a limit for the total, and substitute amounts that fit its own materiality and risk tolerance.